**I'm writing error handling for the call that deletes a group's Claude Code managed settings. The HTTP status isn't specific enough. Where do I find the actual reason?**

Read `error.details.error_code` in the response body. For `DELETE /v1/organizations/claude_code/managed_settings/rbac_groups/{rbac_group_id}`, in the beta Claude Code Managed Settings API for Claude Enterprise organizations, that field holds the endpoint's specific code. It separates cases that share a status: `cmek_key_disabled` and `settings_history_limit_exceeded` both arrive as HTTP 400. Keep a fallback branch too, because this endpoint, like any method in the API, can also return the general HTTP errors.